**The warning-plus-example pattern**

The warning-plus-example pattern is a way to teach Claude a corner case, meaning an input that might otherwise be misclassified. It opens with a sentence that tells Claude what to be careful about, then follows with a sample input and its ideal output in XML tags. For sarcasm in a prompt that labels tweets "Positive" or "Negative", the pattern reads:

```
Be especially careful with tweets that contain sarcasm.
For example:
<sample_input>
Oh yeah, I really needed a flight delay tonight! Excellent!
</sample_input>
<ideal_output>
Negative
</ideal_output>
```

This gives Claude a clear pattern for recognizing sarcastic content.